To write a file downloaded from the Claude API to disk with the Anthropic C# SDK, get the binary response body as a stream, open a destination, and copy one into the other. The destination can be any .NET `Stream`, and here it comes from `File.Open` with `FileMode.Create`. The two calls that move the data are `ReadAsStream()` on the response and `CopyToAsync` on the resulting stream.

```csharp
using System.IO;
using Anthropic;
using Anthropic.Models.Files;

AnthropicClient client = new();
FileDownloadParams download = new() { FileID = "file_id" };

using var response = await client.Files.Download(download);
using var content = await response.ReadAsStream();
using var target = File.Open("report.pdf", FileMode.Create);
await content.CopyToAsync(target);
```